**When can a post say "was X, now Y"?**

Under the social-content-engine skill from Anthropic's small-business plugin, only when Shopify's data backs it. The field `variants[].compare_at_price` is the sole source for a was/now claim. Claude may write one only if two conditions hold: `compare_at_price` exists, and it is higher than `price`. If either fails, the claim is off the table. The skill's Shopify reference adds a related limit on discounts: Claude must never calculate a discount percentage that Shopify did not imply.